Each score from `/eval-builder`, Claude Code's public beta command for evaluating `/code-review`, combines the results from many pull requests. To see which bugs `/code-review` missed and why, ask Claude. The results are saved next to your test set, the list of past pull requests used in the eval, so you can ask about earlier runs as well as the latest one.